# Review of a rollout plan: Code in Claude Desktop for one group (Claude for Government)

**The plan under review.** An organization owner wants only the directory group "Analysts" (pushed from the identity provider over SCIM) to have Code in Claude Desktop:

```
1. Leave the organization's value on; turn the feature on for Analysts.
2. Add one unrelated setting to "Leads", a higher-priority group with no configuration so far.
3. Push the new configuration to all desktops.
4. Announce that it works instantly.
```

**Step 1 excludes nobody.** Code in Claude Desktop is a simple value, where the most specific level wins. Turn it off on the organization's Config page, then choose Analysts in that page's scope bar and turn it on.

**Step 2 has a side effect.** Giving Leads its first setting makes it replace Analysts for people in both groups. The Analysts settings, locked ones included, stop applying to them. Removing a group's last setting, a new priority order, or changed memberships in the identity provider can shift the applicable group likewise.

**Step 3 is unnecessary.** Settings for the Claude applications are delivered the next time each member's application refreshes its configuration. There is nothing to push.

**Step 4 overpromises.** Immediate effect belongs to settings that govern the admin portal. Most application changes wait for a restart, which Claude Desktop prompts for and then requires after the **Restart deadline for configuration changes** has passed. Only a few settings, the **Claude Desktop banner** among them, apply without a restart, and only on Claude Desktop 2.2553.0 and later.